**Q: Scopes for Zoom dashboard meeting data? I need the list, the details, the participants and the sharing info.**

Those are four Dashboards endpoints with four different scopes. The granular OAuth scopes reference in the partner-built Zoom plugin, part of Anthropic's knowledge-work-plugins repository, gives them as follows:

- List meetings uses `dashboard:read:list_meetings`.
- Get meeting details uses `dashboard:read:meeting`.
- List meeting participants uses `dashboard:read:list_meeting_participants`.
- Get meeting sharing/recording details uses `dashboard:read:meeting_sharing`.

Each name is completed by a suffix, either `:admin` or `:master`, and the reference lists both variants for all four endpoints. The full scope for listing meetings is therefore `dashboard:read:list_meetings:admin` or `dashboard:read:list_meetings:master`.